**Q: I'm new to Zoom's APIs. How do I see what groups exist through SCIM2, and how would I add a new one?**

Both actions use the same path in the Zoom SCIM2 API, `/scim2/Groups`, and the HTTP method decides what happens. A GET lists groups, and a POST creates a group:

```
GET  /scim2/Groups    groupSCIM2List
POST /scim2/Groups    groupScim2Create
```

The names on the right are operation IDs, the identifiers each call carries in the endpoint inventory of the Zoom Plugin for Claude, part of Anthropic's knowledge-work-plugins repository. Note the capitalization, which is not uniform: the list operation is written `groupSCIM2List` with uppercase SCIM, whereas the create operation is `groupScim2Create`.